**Availability after purging a file from an uploaded plugin**

Getting a file out of every version of an uploaded plugin in a Claude Team or Enterprise organization means the Owner deletes the plugin, using its row menu on the **Plugins** page or **Inventory** tab of **Organization settings**, and then uploads the corrected one. Any password or key in that file gets changed first. The replacement needs its availability, which controls whether members see and get it, set once more, group settings included. In the gap before that happens, the setting in force is the marketplace's **Default access**.